How long does the record of an agent's conversation last once the task is over? For a session in Claude Managed Agents (beta), it lasts until you remove it. Suppose Claude spent an hour refactoring code in a sandbox: the transcript of that run is still stored afterward, because sessions are stateful by design. To get rid of it, delete the session through the API, which you may do whenever you choose. Any uploaded files have a deletion of their own.